A DevOps engineer routes Claude Desktop on 3P (third-party) through a gateway that serves a model under the alias `acme-fast`. The cost figure on the Usage page looks too low, and heavy use of that alias never moves it.

The estimate, shown when `inferenceModelPricingEnabled` is on, leaves out model IDs that cannot be matched to a Claude model, such as an opaque gateway alias. They stay out until `inferenceModelPricing` gives them a rate. Both keys exist since version 1.37937.0. The engineer adds an entry with all five required attributes, in USD per million tokens (these rates are placeholders):

```json
{
  "inferenceModelPricingEnabled": true,
  "inferenceModelPricing": [
    {"name": "acme-fast",
     "inputPerMtok": 2,
     "outputPerMtok": 9,
     "cacheReadPerMtok": 0.4,
     "cacheWritePerMtok": 2.6}
  ]
}
```

A `modelPricing` in Claude Code's managed settings takes priority over these keys.